In the ticket-deflector skill's refund-denial example from Anthropic's Small Business plugin, the draft presented to the business owner ends with a bracketed note for the owner. In the made-up case it reads: "Refund declined per the 60-day policy. Warranty claim offered per the appliance warranty article. If you want to make an exception for her, tell me and I'll redraft." The note names the policy behind the decline, the article behind the alternative remedy, and offers a rewrite.